A data engineer's nightly job pulls today's skill activity into a warehouse and keeps failing. When he shifts it to earlier days it succeeds, but a figure stored on Tuesday no longer quite matches the same day fetched on Friday.

Both symptoms are expected from the Claude API's Get Skill Usage endpoint, `GET /v1/organizations/analytics/skills`, which serves Claude Enterprise organizations through an API key with the `read:analytics` scope. Data typically becomes available with a 1-day lag, and the lag varies by query. A request for a date that is too recent returns an error that names the latest available day, which tells him what to ask for instead. Numbers for a day may also be revised by a few percent over the following days, so his job should fetch recent days again and overwrite the earlier values.